# Briefing: Cross-Plugin Checks in the Legal-Clinic Plugin

**Subject.** The `/legal-clinic:build-guide` skill, part of the legal-clinic plugin for law school clinics in `anthropics/claude-for-legal`, includes a step on letting students use skills from other plugins.

**The offer.** The supervising attorney is asked whether students should use outside skills such as defined-terms checks, document consistency, section references and research verification. The skill offers to wrap them in supervision. Under that arrangement a student runs the check, the output flags uncertainty for the supervisor, and nothing leaves without the supervisor's sign-off. The preceding step, on review gates, starts from a similar position: by default, everything client-facing needs supervisor review before it goes to a client.

**Examples the skill offers.**

- A transactional clinic can use `commercial-legal:review` for NDA triage and vendor review. The student runs the review, and the output is flagged for the supervisor before going to the client.
- An immigration clinic can use `litigation-legal:chronology` to build a timeline from client documents, flagged for supervisor review before it feeds a filing.
- A housing clinic can use `litigation-legal:subpoena-triage` when a client brings in a subpoena. The student drafts the response plan and the supervisor signs off.
- Any clinic can use `privacy-legal:triage` if a student handles a matter where personal data is shared outside the clinic.

**What gets recorded.** When the supervisor names a skill, Claude is instructed to note three things: the skill name, the situations in which students should use it, and the supervision wrapper that applies. The wrapper is one of "always reviewer," "only when flagged" or "never without supervisor."